**Q: How do I work out which Claude model is really cheapest for my job? I only have the rate card.**

Per-token price lists do not predict the ranking. Run the candidates on your own traffic and compare cost per completed task, including the larger model at reduced effort.

Two results from one Anthropic coding subset show why. A model with twice the token prices of the tier below it, run at `low` effort, matched that lower model at its default effort for about 7% more per solved task. On the same subset, the model one tier below Claude Fable 5.1, at its default effort, matched Claude Fable 5.1 for a fraction of the cost, because both largely saturate that subset.